Yuki, a financial analyst, ran out of her monthly Claude allowance in the middle of preparing a board pack. She doesn't know who at her company controls the limit, and she has started drafting an email to the general IT mailbox, hoping someone forwards it to the right person.

Claude Enterprise has a built-in path for this. A member who hits their spend cap, the monthly limit on their usage, sees an in-app prompt to request more. The request routes to the organization's Admins and Owners, who approve or deny it.

Yuki can submit the request from that prompt. Her usage stays paused until the request is approved or her limit resets with the new month. In-product requests can sometimes wait days for a decision, and large organizations commonly route them through their own ticketing, so she should check whether her company does that.